**Q: Most of what I care about is biological processes rather than drugs or tissues. I think Enrichr MCP Server has something aimed specifically at that, is that right?**

Yes, it does. Among the features listed for Enrichr MCP Server in the Claude marketplace is GO Enrichment Analysis, described as a "Specialized tool for GO Biological Process enrichment analysis". GO stands for Gene Ontology. This feature is listed separately from the plugin's multi-library analysis, which queries multiple Enrichr libraries simultaneously. Enrichr MCP Server, made by Tianqi Tang, is a Model Context Protocol (MCP) server that uses the Enrichr API, and it returns only statistically significant results (adjusted p < 0.05).